**How do I remove a role-based access group through the API?**

*We're on Claude Enterprise, and I want to script the cleanup of some old access groups. What's the call?*

Use the Delete RBAC Group endpoint of the Claude API. RBAC stands for role-based access control. Send a `DELETE` request with the group's ID in the path:

```
DELETE /v1/organizations/rbac_groups/{rbac_group_id}
```

Your plan qualifies, because this endpoint, like everything in the RBAC Groups API, is open to Claude Enterprise organizations only. Watch for one exception as you script the cleanup: a group that an identity provider provisioned (source type `"scim"`) can't be deleted via the API while a directory is connected.